**The tool runner, `tool_result`, and the process that runs the browser toolset**

The tool runner, which can run the agentic loop for you, and `tool_result` (`toolResult` in TypeScript) both execute the beta browser toolset inside the process of the code that calls the Claude API. That code holds your API key and the conversation, so it runs outside the browser's container. As a result, the toolset and the browser see different filesystems. In both the Python and TypeScript SDKs, treat a browser set up this way as remote and apply the rules for remote browsers.